# Retrieval-Augmented Generation with the Claude API

An online appliance store may keep thousands of help center articles and use Claude to answer customer questions. Attaching the whole collection to each question would make every request slow and expensive. Retrieval-augmented generation (RAG) avoids this cost: the app retrieves only the documents that match the question, and Claude answers from those.

For "How do I return an order?", the store's app searches its help center, finds two articles (one on returns and one on refunds) and passes along only those two.

## How a retrieved document is packaged

Each document travels in a search result block. In Python, the block for the returns article is:

```python
{
    "type": "search_result",
    "source": "help.example.com/returns",
    "title": "How to return an item",
    "content": [
        {"type": "text", "text": "Start a return from the Orders page. Returns are free."}
    ],
    "citations": {"enabled": True},
}
```

Here `source` says where the document lives (in this app, its web address), `title` names it, `content` is a list of text blocks with the document's text, and `citations` switches citations on.

An app that searches before calling Claude puts the customer's question and one such block per article into a single user message.

## Why the title and source are included

Customers often want to see which articles an answer relied on, either to read more or to double-check it. A citation is a reference attached to part of Claude's answer, and a citation from a search result carries the title and source of the document used. Next to the sentence "You can start a return from the Orders page," the store's app can therefore show a link to "How to return an item." Claude cites a search result only if citations are enabled on that block.